**Q: I hit "Skip for now" twice while making my Linked billing app, and now its page shows warnings. Did I break something?**

Nothing is broken. That is the expected path for Linked billing (beta). During creation, the Claude Console first asks for client authentication in a dialog box, then shows an **API authentication** screen. Clicking **Skip for now** on both lets the Console create the app without those settings.

The warnings on the app's page point to what you need to set up next, and they stay until you fill in the settings you skipped. Client authentication, for example, is configured on the app's **Client authentication** tab, where you choose your identity provider and set which tokens match.